When a Claude API request fails from code running inside a Claude Managed Agents cloud sandbox, check two things: whether the sandbox is `limited`, and which organization owns the key. A key belonging to the session's organization can produce a different error from a key belonging to another organization. A call's absence from Anthropic's published lists of failing calls does not prove that the API accepts it, since those lists are partial. This behavior belongs to `limited` cloud sandboxes in the Managed Agents beta, whose header is `managed-agents-2026-04-01`.